**Our old system prompt says "hold all findings for the final response." Reviewers now want to follow along while Claude Sonnet 5.5 works. What should change?**

Delete that line first, along with any other instruction that holds updates back. Next, state in the system prompt when you want updates. One pattern is to ask for a line on what the model is about to do before its first tool call and a short recap at the end:

```text
Before your first tool call, say in one line what you're about to do. End with a short recap.
```

Claude Sonnet 5.5 follows instructions like this. Updates at set points help most in human-in-the-loop work, which is what your reviewers are doing.